A developer of a recipe-planning assistant wants to change Claude's instructions when a user switches to a vegetarian menu halfway through a chat. Before adopting any new API feature, the team fills in a reference table of each feature's data handling status, and this row is blank.

The feature is mid-conversation system messages: entries with `role: "system"` appended to `messages` in the Messages API, at the point where a new instruction starts to apply. For the table, the status under zero data retention (ZDR) is "eligible", with one condition: restrictions apply to Covered Models. The row should record both the eligibility and that restriction, and the developer should check whether the chosen model is a Covered Model. The eligibility rests on how the feature works, since these messages go through the standard inference path and nothing is stored server-side after the response.